**So gap analysis in the Operations plugin's compliance-tracking skill goes beyond spotting what's missing and includes a plan to fix it. Is that accurate?**

Yes. The skill, from Anthropic's anthropics/knowledge-work-plugins repository, describes gap analysis in three parts. It starts with a comparison of requirements versus the current state. To that it adds a prioritized remediation plan and a timeline to compliance. Gap analysis appears twice in the skill: it is one of the four tracking components, with control inventory, audit calendar and evidence management, and gap analyses are also among the outputs that the skill tells Claude to produce.